A spreadsheet should update itself when someone changes an input, and a total computed in Python and pasted in as a number cannot do that. The fix is to store the calculation in the cell, so that B10 holds a formula over the range above it:

```python
sheet['B10'] = '=SUM(B2:B9)'
```

"Use formulas, never hardcoded results" is how the xlsx skill in Anthropic's anthropics/skills repository states this rule, one of its requirements for every output.